**Q: What's in the image for the claude-quickstarts self-hosted Docker demo? My agent is going to need a few more programs than the basics.**

The `Dockerfile` in `managed-agents/self-hosted-sandboxes/docker` starts from `debian:12-slim`. It adds the `ant` CLI, with the version pinned by `ARG ANT_VERSION` and fetched for the image's architecture, along with `rg`, `git`, `curl` and `jq`. It sets `ENTRYPOINT ant beta:worker run`, so each per-session container starts the worker that serves a managed-agent session's tools. Anything else is up to you, and the demo's README says to add whatever else your agents need. The demo's `start.sh` script builds the image before it begins polling for sessions.